An unquoted header value such as `0042` or `true` stops a self-hosted Claude Managed Agents server from starting, because YAML doesn't read those values as text. Quoting each fixed value avoids the failure:

```yaml
# Server refuses to start
x-cost-center: 0042
# Accepted
x-cost-center: "0042"
```

The header name here is only an example. The rule covers the custom request headers that the server attaches to all of its model calls, which are listed as name and value pairs in `inference.headers`, a file-only setting that is unset by default.